Two credentials already sit in a property-management firm's vault: one that its tenant-email assistant uses to call Claude models, and one that feeds an analytics report. To save a request to an owner, a developer plans to reuse one for fetching the organization's event history.

Neither works with the Compliance API, whose Activity Feed provides that history. The first is a Claude API key (`sk-ant-api03-...`), created on the API keys page in the Claude Console for calling models through the Claude API. The second is an Analytics API key, which serves the Claude Enterprise Analytics API. It is easy to confuse with the right credential, since it comes from the same API settings page in claude.ai as a Compliance Access Key.

For the Activity Feed, the developer requests a Compliance Access Key (`sk-ant-api01-...`) or a Console Admin API key (`sk-ant-admin01-...`).